Henrik works at a manufacturer that runs its own GitLab server. A friend whose projects live on `gitlab.com` told him that `/code-review --comment 123` in Claude Code puts review findings on merge request 123. On Henrik's repository, the number isn't taken as a merge request.

The difference is the checkout's origin. Claude Code treats a bare number or branch name as a merge request only when the origin is on `gitlab.com`. On a self-managed GitLab instance, the merge request has to be passed as its URL or as a `!123` reference:

```text
/code-review --comment !123
```

The `--comment` flag posts the findings on the merge request as a single note, using GitLab's `glab` CLI. That requires Claude Code v2.1.257 or later, and without `glab` installed Claude prints the findings in the terminal.